Scheduled jobs, reports, account or user configuration and other deterministic backend automation need repeatable behavior and explicit control over each request and response. Zoom's REST API offers both, and work of this kind should not be moved to a design that routes only through MCP, the path intended for AI-agent tooling. That is the position of the `zoom-general` skill in the partner-built Zoom plugin for Claude, whose "API vs MCP Routing Matrix (Hard Stop)" sends these tasks to `zoom-rest-api`.